Tracking when work finishes in a multiagent Claude Managed Agents session takes two webhook subscriptions, because endings are reported differently by thread kind. The primary thread's end shows up as `session.status_terminated`, a session-level event. For a child (subagent) thread, either finishing its work or being archived yields `session.thread_terminated`. A handler that waits on the thread-level type to learn that the primary thread is done will never receive that signal.